Writing adjustments for a general ledger versus subledger break is reserved for the resolver in Anthropic's GL Reconciler agent plugin, part of the `anthropics/financial-services` repository. Diagnosing the break is kept separate from that work. The diagnostic role belongs to the break-trace skill, which identifies the root cause and may return `adjust` as the action for a break, yet does not post anything itself.